An engineering manager curates her team's plugin marketplace for Claude Code and wants to fix it at one exact, reviewed commit so a branch moving forward doesn't change what people install. Part of her team updates often, and part has not updated in a while.

Claude Code 2.1.325 changed the marketplace `ref` to accept the full ID of any commit on a branch or tag, which lets her pin to that commit. The pin has a cost on older installs: clients before 2.1.325 can't clone a marketplace pinned this way, and it stops loading for them. Before she switches the `ref` to a full commit ID, she needs everyone who uses the marketplace on version 2.1.325 or later.